URLs that a Managed Agents agent on Amazon Bedrock may fetch with web_fetch can come from three places: the results of custom tools, the results of the web_search and web_fetch tools, and the text of user messages. The Anthropic Terraform provider reports each one as a nested attribute, named `client_tool_results`, `server_tool_results` and `user_input` respectively. In the `anthropic_beta_bedrock_agent` data source, all three sit inside the read-only block `tools.agent_toolset_20260401.configs.web_fetch.url_sources`.